A gym chain's membership tool replies with chatty paragraphs such as "Dana joined in March and has visited often," plus every stored field. Once Claude began calling it from scripts, the results stopped being parsed correctly.

In programmatic tool calling on the Claude API, Claude writes code in a code execution container (`code_execution_20260120` or later) and deserializes tool results inside that code. Three design habits help. Describe the output in detail in the tool description, covering the JSON structure and each field's type. Return structured, machine-readable data such as JSON. Send only the data that is needed, which keeps processing overhead low.

The gym's description could say that the tool returns a JSON object with `member_id` (string) and `visits` (integer), matching results like this:

```json
{
  "type": "tool_result",
  "tool_use_id": "toolu_01",
  "content": "{\"member_id\": \"M4\", \"visits\": 17}"
}
```